**What ties an `mcp_toolset` entry to a particular MCP server in a Claude Managed Agents definition? Ruby example, please.**

The server's name. You declare the MCP (Model Context Protocol) server under `mcp_servers` with a type, a name and a URL, then add a `tools` entry whose `mcp_server_name` repeats that name:

```ruby
agent = client.beta.agents.create(
  name: "GitHub Assistant",
  model: :"claude-opus-5-6",
  mcp_servers: [
    {type: "url", name: "github", url: "https://api.githubcopilot.com/mcp/"}
  ],
  tools: [
    {type: "mcp_toolset", mcp_server_name: "github"}
  ]
)
```

Here `"github"` appears in both places. The declaration carries no authentication at all: tokens do not belong in the agent's `mcp_servers` entry. Auth goes in a vault, a store of credentials that you attach when creating a session through the `vault_ids` parameter.